**Q: Survival-type endpoint. What does the clinical-trial-protocol skill put in the sample size write-up?**

Survival and time to progression are time-to-event endpoints, and the clinical-trial-protocol skill in Anthropic's anthropics/healthcare repository has a template for them in Section 9.2 (Sample Size Determination). The protocol states the median time in the control group and the median time in the treatment group, both in months, along with a hazard ratio (HR) calculated from those medians. The statistical test is the log-rank test. It also gives the accrual period, the follow-up period and the number of events required, followed by the calculated sample size per arm and the total enrollment target.